The Benchling integration, also called the Benchling connector, connects Claude to data on the Benchling R&D platform. Scientists ask Claude questions and receive clear summaries. Those summaries include links back to the source experiments, notebooks, and structured records in Benchling. Existing Benchling access permissions stay in effect while Claude works with the data.